**Counting Claude models for a dashboard, and I'm worried about only getting the first page of results. What's the safe pattern?**

Iterate the object that the Models API call `client.models.list()` returns. It is a page object that auto-paginates as you loop over it, so the loop reaches all models without paging code from you. In Python:

```python
count = 0
for m in client.models.list():
    count += 1
```

Loop over the page object itself and do not use `.data`. A comprehension such as `[m.id for m in client.models.list()]` works as well, because it iterates the same object. If the dashboard backend is in TypeScript, that SDK has the same method name and also auto-paginates on iteration.